**Explaining the choice of control group**

Why a trial uses a placebo, active drug, dose-response or historical control, why it is designed for non-inferiority instead of superiority, and what known or potential problems the chosen control group raises for the specific disease and intervention(s) under study are questions a protocol author is asked to address. `FDA-Clinical-Protocol-Template.md`, in the anthropics/healthcare clinical-trial-protocol skill, assigns them to Section 4.2, Scientific Rationale for Study Design.